Step 5 of the vendor-agreement-review skill in Anthropic's claude-for-legal repository handles escalation routing. Claude is told to check the escalation matrix in `~/.claude/plugins/config/claude-for-legal/commercial-legal/CLAUDE.md` against the contract's dollar value, the presence of any critical issues, and automatic-escalation triggers such as unlimited liability or IP assignment. The "Approval routing" template then names the required approver and any business owner sign-off. It ends with a recommended next step: send redlines to the counterparty, escalate to the GC (general counsel) before responding, or get business input on a commercial term first.